A product manager at an insurer with Medicare, Commercial and Medicaid business is tempted to use a single generic letter for everything. Before settling that, he reads the template guide for the Prior Authorization Review skill, a Claude Code skill in the anthropics/healthcare repository.

The guide advises customizing per payer type by creating separate templates for Medicare, Commercial and Medicaid. Names such as `medicare_approval_letter.txt`, `commercial_denial_template.txt` and `medicaid_pend_notification.txt` show both the payer type and the decision type. The guide also advises including required elements, which means making sure regulatory disclosures are present in the notification letters, such as appeal rights for denials. Its last tip concerns branding: replace the placeholder letterhead with the organization's own. He plans a set of templates for each payer type and checks each against these points.